When Anthropic's Pricing page is unavailable during a Claude API cost audit, per-token rates can still be worked out from what the organization actually spent. Spend divided by the matching token count over one date range gives an effective realized rate. The numerator comes from `GET /v1/organizations/analytics/cost` and the denominator from `GET /v1/organizations/analytics/usage`, both part of the Usage and Cost Analytics API. An auditor who has no access to those reports asks the user for the current rates instead, and the audit report states that the Pricing page fetch failed.